Planning payroll, closing the month, and getting a Monday brief are three jobs that a small business can work through with Claude. Each of the three is available as a workflow, and all of them come from the same installable, customizable package: the Claude for Small Business plugin, which is featured in Claude Academy's "Claude for small business" collection.